**Q: My minimal Linux image has `/bin/sh` plus Bash at `/usr/local/bin/bash`. I'll use an SDK worker rather than the CLI, so that should do?**

It won't, and choosing an SDK doesn't change the rule. Every self-hosted Claude Managed Agents (beta) worker, whether it is the `ant` CLI worker or an SDK worker, needs a Linux or macOS host with `/bin/bash` at that exact path. The worker's `bash` tool runs `/bin/bash` directly without consulting `PATH`, so a copy elsewhere isn't picked up, even when your own shell finds it.

Make sure the image has `/bin/bash` before you start the worker. The same rule has a consequence on macOS: `/bin/bash` there is the system Bash 3.2, so that is the version the tool runs.